Google Drive and Slack are available as native Claude integrations, while Notion, Atlassian Confluence, Box, Figma, Gong, Granola and Microsoft 365 are the seven MCP servers that the Brand Voice plugin supports. A user who starts brand discovery with no platforms connected at all is meant to be given both lists. The instruction to share them is part of the platform validation in the plugin's `/brand-voice:discover-brand` command.